**Q: I supervise a law school clinic and someone mentioned a "build-guide" command in Anthropic's legal plugins. What is it for?**

A: It is a skill in the legal-clinic plugin, which lives in Anthropic's claude-for-legal GitHub repository. You run it like this:

```
/legal-clinic:build-guide
```

The skill helps a clinic's supervising attorney author or revise a guide for one practice area. That guide configures how the plugin's student-facing skills behave, so it is the place to tune them for your clinic type or to set your teaching philosophy as plugin configuration. The command accepts an optional argument naming the practice area, such as "immigration" or "housing".